**Can one helper function fetch both the checkpoint and the signing keys, or do they authenticate differently?**

The request side can be shared. Both endpoints of the Access Transparency transparency log (beta, in the Compliance API) want a Compliance Access Key in `x-api-key` and a version in `anthropic-version`:

```bash
for path in checkpoint keys; do
  curl --fail-with-body -sS \
    "https://api.anthropic.com/v1/compliance/transparency_log/$path" \
    -H "x-api-key: $ANTHROPIC_COMPLIANCE_ACCESS_KEY" \
    -H "anthropic-version: 2026-10-21"
done
```

The responses need separate handling. `/checkpoint` returns the log's latest signed size and root hash as a C2SP signed note in `text/plain`. `/keys` returns the verifier key set as JSON. The key needs the `read:compliance_activities` scope, and a parent-organization key must also pass the `organization_id` query parameter naming one child organization.